**Q: I'm curious why two AI researchers would pick search, of all things, as the problem to work on. What did the people behind You.com see in it?**

Richard Socher and Bryan McCann recognized early in their careers that large language models (LLMs) could re-imagine online search, where billions of questions were being asked daily. In Anthropic's customer story on You.com, McCann, the company's CTO, explained the reasoning: "We were looking at the search box as the starting place people go whenever they need something, want something, or want to do something. We saw a huge opportunity for impact if AI could better understand their search motivation."